**Time estimates: scope, precision, and assumed worker**

A time estimate from Claude Opus 5.6 is the model's forecast of how long its own work will take. Getting one requires no prompt changes. The question can cover a single task or a whole roadmap. Two limits apply: the estimates are rough, and they usually assume that the model does the work. For work that people will carry out, state that in the prompt.